# Which steps happen in claude.ai when Claude Tag is managed with Terraform

Adopting Terraform for Claude Tag does not end the work in claude.ai. The `anthropics/anthropic` provider manages Claude Tag's Slack channels and workspaces, and it is usable for this only by Claude Enterprise organizations, because the underlying Claude Tag API is a beta limited to them. Several jobs still belong to the web app or to a specific person.

**Finding the organization ID.** The provider block needs the Enterprise organization's ID in `organization_id`. Make that organization the active one in claude.ai, open **Settings > Account**, and copy the value labeled **Organization ID**.

```hcl
provider "anthropic" {
  organization_id = var.organization_id
}
```

The ID has to be paired with an Enterprise Admin API key issued for the same organization. A safeguard called the organization pin halts the provider when the key comes from a different one.

**Connecting a Slack workspace.** None of the provider's resources connects a workspace to Claude Tag. That step can be done in claude.ai.

**Creating a Bundle.** The same gap applies here: there is no resource that makes a new Bundle, and claude.ai is where you can create one. What Terraform contributes is the attachment. An `anthropic_beta_claude_tag_bundle_target` resource represents a Bundle target, the link between a Bundle and a channel or workspace.

**Limiting manual edits.** Claude Tag read-only mode is turned on by an organization owner. With it on, most changes that people would otherwise make in claude.ai or Slack are stopped, while the Terraform provider keeps working.